**Restarting workers during a deploy without losing memory edits**

*We redeploy our self-hosted Claude Managed Agents workers mid-session. What survives in the memory stores with a clean shutdown versus a hard kill?*

A graceful stop of the worker (beta feature), or stopping the session's work item, still uploads new and changed memory files and removes the store directories. It sends no deletions. A memory that the agent deleted therefore remains in the store, unless an earlier sync had already deleted it there.

A killed worker runs no teardown. Edits that hadn't synced are lost, and the store directories stay behind on the filesystem. For deploys, stop workers gracefully and expect that the agent's most recent deletions may not have reached the store.